Sixty engineers at Victor's logistics company use Claude Code, and each new hire hits the same blocks when pushing to the company's source-control org or writing to a team bucket. As the administrator, Victor has been circulating a wiki snippet for people to paste into their own settings.

Managed settings fit this job: an organization can use them to deploy its `autoMode` configuration across the organization. The `autoMode` block tells the auto mode classifier, which checks tool calls in place of routine permission prompts, which repos, buckets and domains the organization trusts.

The blocks happen because the classifier trusts only the working directory and the current repo's configured remotes by default. Victor lists the shared destinations in `autoMode.environment` and deploys that configuration through managed settings. On Team and Enterprise plans, auto mode also has an organization-level control among its requirements.